Tomás reviews code for a retailer's merchant assistant. A teammate proposes that the helper model see the whole chat and be able to stage price changes itself. Tomás asks what a helper call is allowed to see and do.

The answer in Anthropic's anthropics/commerce-agents repository is narrow. The helper is a `DelegateExtension`, the one shape a second model call takes there. Its inputs are a brief and the handles in `DelegationContext`; it never receives the conversation or the executor, the component that runs tool calls. Its output is a single result, validated against `result_model`. It cannot write, it cannot present, and it cannot call another delegate.

The teammate's design breaks two of these limits. What the helper needs has to reach it through the brief and those handles, and any write stays with the main agent.